An agent ID alone won't start a session on a self-hosted Claude Managed Agents server; an environment ID is needed as well. They look like `agent_011CYm1BLqPXpQRk5khsSXrs` and `env_01595EKxaaTTGwwY3kyXdtbs`. With both exported as `AGENT_ID` and `ENVIRONMENT_ID`, Python code hands them to `client.beta.sessions.create` and gets back a `sesn_` ID:

```python
import os
from anthropic import Anthropic

session = Anthropic().beta.sessions.create(
    agent=os.environ["AGENT_ID"],
    environment_id=os.environ["ENVIRONMENT_ID"],
)
print(session.id)
```